To keep a plain-text copy of a Claude Code conversation, on the clipboard or on disk, use `/export`. The bare command brings up a dialog offering both destinations. Adding a filename skips the dialog and sends the text straight to that file. Pick a name that is not yet taken, because Claude Code v2.1.327 and later refuses to export to an existing file.

```
/export
```